A publisher runs two Claude projects in separate organizations: a copy-editing helper for staff and a book recommendation chat for readers. Anthropic has approved its application, and the platform engineer wants an agenda for one meeting before anyone touches a setting.

Finishing setup of Enterprise Frontier Safeguards (EFS, in beta) on Claude Platform depends on three decisions:

1. **Whether to accept the terms.** EFS and Enterprise Data Controls need them. The data retention exemption for Covered Models (models that require data retention) doesn't, because eligible **Internal use** organizations get it either way.
2. **How each organization is used.** The answer is internal use or customer use, and it must reflect real use.
3. **Which organizations to link or create.** EFS works only in an organization linked to the company in the Verification Portal.

Deciding first matters because the publisher can't undo some choices itself, such as linking an organization or selecting **Customer use**.